# Worked example: a calculator tool with the Anthropic Ruby SDK

This example gives Claude a calculator through the Claude API and lets the SDK run it. It needs Ruby 3.2.0 or later and the `anthropic` gem, which `bundle add anthropic` puts in the `Gemfile`.

The client is built without arguments, because the Ruby SDK reads the key from the `ANTHROPIC_API_KEY` environment variable by default:

```ruby
anthropic = Anthropic::Client.new
```

First comes the input schema, which describes the arguments that the tool accepts. It inherits from `Anthropic::BaseModel`. Two fields are floats, and `Anthropic::InputSchema::EnumOf` lists the four operator symbols.

```ruby
class CalculatorInput < Anthropic::BaseModel
  required :lhs, Float
  required :rhs, Float
  required :operator, Anthropic::InputSchema::EnumOf[:+, :-, :*, :/]
end
```

Next is the tool. It inherits from `Anthropic::BaseTool`, points to its schema with `input_schema`, and does its work in `call`, where the fields are available as methods such as `expr.lhs`.

```ruby
class Calculator < Anthropic::BaseTool
  input_schema CalculatorInput

  def call(expr)
    case expr.operator
    when :+ then expr.lhs + expr.rhs
    when :- then expr.lhs - expr.rhs
    when :* then expr.lhs * expr.rhs
    when :/ then expr.lhs / expr.rhs
    else raise ArgumentError, "Unsupported operator: #{expr.operator}"
    end
  end
end
```

The tool runner, called through the `beta` namespace, handles the tool execution loop automatically. Its `tools` array takes an instance, `Calculator.new`, and `each_message` passes each message to the block.

```ruby
anthropic.beta.messages.tool_runner(
  model: Anthropic::Model::CLAUDE_OPUS_5_6,
  max_tokens: 1024,
  messages: [{role: "user", content: "What's 15 * 7?"}],
  tools: [Calculator.new]
).each_message { |message| puts message.content }
```